**Q: I've always assumed date math is trivial for a language model. Can't I just let Claude add a few hundred days to a date on its own?**

That assumption is risky. Claude doesn't always handle time-based addition well, and the weakness shows most when the calculation looks many days into the future, which is exactly your case. Claude Academy's course "Claude with Google Cloud's Vertex AI" describes this as a general limitation of Claude and names no particular model version. Its reminder project avoids the problem by giving Claude a custom tool that adds a duration to a date and time, so the arithmetic comes from a reliable tool rather than from Claude's own calculation.